Export, in a custom Claude artifact's title menu, saves the artifact as a file for use outside Claude; pick HTML to get an HTML copy. That copy loses some abilities. The parts of the artifact that save entries, that use Claude, or that rely on connected tools such as Google Calendar or Asana stop working once exported.